**A removal wrapped in another shell construct**

Wrapping `rm -rf ~` in parentheses, as in `(rm -rf ~)`, doesn't hide it from Claude Code, and neither does tucking it into an `echo` as `echo "$(rm -rf ~)"`. Subshells, brace groups written `{ ...; }`, process substitution written `<(...)`, and command substitution in either its `$(...)` or its backtick form all get examined. The feature doing this is the critical-path check, which guards directories like the home directory and filesystem root against `rm` and `rmdir`. Some commands still escape it, and one that does receives no special handling, so an allow rule or `bypassPermissions` mode can approve it without prompting.